Base64 strings arranged in RFC 9162 order form the proof that the beta Access Transparency transparency log extends a checkpoint you kept, and they arrive in the `hashes` array. The target of the proof comes in the same Compliance API response: `checkpoint`, a string containing the latest signed checkpoint, from which you read the tree size. You can recognize this response from `GET /v1/compliance/transparency_log/consistency` by its constant `type`, `transparency_log_consistency_proof`.